Priya trades derivatives and has a feeling that options on a name she follows are pricing in bigger moves than the underlying has actually been making. She wants to test that and get the risk figures for one specific contract.

Option Volatility, a workflow in the LSEG plugin for Claude, is built around those steps. As described in the marketplace listing, it analyzes the vol surface and prices specific options with full Greeks, the measures of an option's price sensitivities. It then compares implied versus realized volatility, setting what option prices imply against what occurred, to identify trading opportunities. That comparison is the direct test of Priya's hunch. The workflow belongs to the Equities & Derivatives group, and the plugin is designed for professionals with active LSEG data entitlements.